**Claude Managed Agents is absent from the `mcp-client-*` requirement**

Claude Managed Agents supports MCP tunnels, the Claude Platform research preview for reaching private Model Context Protocol (MCP) servers, just as the Messages API does. The required beta headers for tunnels name only one of the two APIs, however:

| Header | Named API |
| --- | --- |
| `mcp-client-2026-11-21` or `mcp-client-2026-09-15` or `mcp-client-2025-11-20` | Messages API |

None of the three values lists Managed Agents.